**Frequency limits on `<claude-code-hint />` prompts**

The `<claude-code-hint />` tag, a CLI's stderr recommendation of its official-marketplace plugin, is subject to three frequency limits in Claude Code. A session shows at most one prompt. A plugin is prompted for once ever, regardless of the user's answer. No prompts appear after 100 plugins have been prompted for on that machine. Since Claude Code prompts for each plugin once, the CLI can emit the tag on every invocation.